# Worked example: uncapped liability in the Acme MSA

A lawyer using the commercial-legal plugin from anthropics/claude-for-legal finds a liability problem and runs the escalation-flagger skill, whose argument can describe an issue or reference a review memo. This request describes the issue:

```
/commercial-legal:escalation-flagger
The Acme MSA has uncapped liability — who approves and what do I say?
```

The skill exists for this sort of question, along with "escalate this" or "does this need GC sign-off", and for issues that another skill finds beyond the reviewer's authority.

Its instructions first have Claude load the Escalation section of the practice profile, the team's `CLAUDE.md` file. Claude must also settle the company's side before matching. If Acme supplies goods or services, the deal is purchasing-side; if Acme buys the company's product or service, it is sales-side. Should that be unclear, Claude is told to ask.

Claude then characterizes the issue and matches it to the escalation matrix, the team's table of approval authority. The first test is whether the issue is an automatic trigger. Suppose this team's profile lists unlimited liability as one. The issue then goes to the person named for that trigger. Had it not been a trigger, the next test would be contract value above the reviewer's threshold, routed to whoever has authority at that dollar level. After that comes a deviation outside all documented fallbacks, routed to whoever can approve non-standard terms. If all three tests came back negative, the reviewer could approve without escalating.

With the approver named, Claude drafts the ask and shows it. The skill's fifth step is not to send: the lawyer sends the message.